# Plan review: retiring the Claude Desktop account block while removing users

**Proposed plan.** A team is leaving the organization. In the Enterprise Admin Console, the administrator intends to remove those users first and later turn off **Block other accounts after a member signs in**, the switch that stops personal accounts and other organizations' accounts from signing in to Claude Desktop.

**Finding 1: the order is backward.** Changes to the switch, and to the **Allowed organizations** list of exempt organizations, arrive on a device when a user next uses Claude Desktop there while signed in to your organization. After a user is removed, their device can't get the change.

**Finding 2: waiting for expiry is slow.** The block does lapse by itself, but only at the first app start roughly 30 days after someone last used Claude Desktop on that device signed in to your organization. Departing users who want to use a personal account would be kept out until then, unless the block is removed at the device.

**Revised plan.**

1. Go to **Organization settings > Desktop 3P > Connection** and, under **Desktop sign-in**, turn off **Block other accounts after a member signs in**. This removes the block for every device, not just those of the departing team.
2. Have each departing user use Claude Desktop while still signed in to your organization, so that the device gets the change.
3. Remove the users from the organization only after that.

**Fallback for a missed device.** The person signs out, quits Claude Desktop, and deletes `saved-org-lock.json` from the application data directory.